**Q: We haven't built any evals yet. Can we still work on latency for our Claude API service, and how should we present the numbers?**

You can still try changes and time them, but the results carry a weaker status. An eval is your project's test of answer quality, and without one nothing shows that a faster setup still answers as well as the current one.

The claude-api skill's `/claude-api latency-optimize` workflow therefore treats every change made without an eval as a proposal, never a win. Any timing you report should carry the label "quality not checked". If a change shortens the measured wait, write down the seconds with that label beside them. To promote the proposal to a win, you need an eval showing that quality held on your workload.